**Q: How much context does on-demand tool lookup save? Numbers, please.**

The figure given in the Claude Cookbook recipe "Tool search with embeddings" is 90% or more. The saving comes from replacing upfront tool definitions with a single `tool_search` tool: the definitions no longer all sit in the context window, because `tool_search` returns only relevant capabilities when they are needed. The comparison is against front-loading hundreds of definitions, an approach that the recipe calls impractical beyond about 100 tools. Besides the reduction in context usage, the Python recipe says the same change enables applications that scale to thousands of tools.